**How should I enter an internationalized domain name in an agent's allowlist or blocklist?**

Write it in Punycode, the ASCII form that begins with `xn--`. Claude Managed Agents (beta) requires every domain in `allowed_domains` and `blocked_domains` on the `web_search` and `web_fetch` entries to be ASCII: letters, digits, hyphens, underscores and dots. An entry with non-ASCII characters breaks a format rule, so the API returns a 400 `invalid_request_error` whose message names the list and the domain's zero-based position.

The Messages API is more lenient. Its web search and web fetch server tools accept Unicode entries in the same fields, although it recommends against them. A list carried over from Messages API requests may therefore need its Unicode entries converted first.